**Q: Can my custom tool stream partial results, like "40% done", back to the agent while it's working?**

It can't. In a Claude Managed Agents session with async tools (beta, header `managed-agents-2026-04-01`), a call has only one result, so a custom tool (one whose calls your own code answers) has no way to send progress while it runs.

Use a message for updates. Send a `user.message` with text such as "The deploy is 40% done", and keep the call's single result for when the work finishes. Note who receives the update: the primary thread reads the message, even when a subagent made the call. Mentioning which job the update concerns gives the primary thread the context.